**Logs and spans: two ways to watch Claude API requests from TypeScript**

An application built on the Anthropic TypeScript SDK (`@anthropic-ai/sdk`) can observe its requests through log messages or through OpenTelemetry tracing. The two are set up in different places.

*Logging* is configured on the client. Messages go to `globalThis.console` unless the `logger` option supplies another destination. Most logging libraries work there, including winston, bunyan, consola, signale, @std/log and pino; if yours doesn't, open an issue.

At the `'debug'` level the SDK logs HTTP requests and responses, including headers and most bodies:

```typescript
const client = new Anthropic({
  logLevel: "debug"
});
```

How much of that detail is visible depends on the logger. With the default logger, as in the code above, headers and bodies are printed, but Node.js and Bun abbreviate nested values. A request's `messages` therefore reads `[Array]` in place of the conversation. Some other loggers, pino for one, print the message text alone and show no headers or bodies. Log messages are meant for debugging only, and their format and content may change between releases. Some authentication-related headers are redacted, but sensitive data in bodies might still be visible.

*Tracing* starts in the application. Once the application registers an OpenTelemetry tracer provider, the SDK emits a span, which is a trace record of one operation, for each request that it sends. Those spans can be forwarded to an observability platform.

A developer who wants to inspect the headers of a call during debugging would use the default logger at `'debug'`. A team that wants every Claude request to appear in its observability platform would register a tracer provider.